`{"type": "billing_policy", "bill_to": "user_profile"}` is the `billing_policy` value that charges a Claude API request to a linked customer in Linked billing (beta). It goes in the request body and works together with two headers: `anthropic-user-profile-id`, naming the user profile that holds the customer's connection, and the beta header `user-profiles-billing-2026-10-01`.

```json
"billing_policy": {"type": "billing_policy", "bill_to": "user_profile"}
```

Check the profile ID each time you send a request. If it belongs to a different linked customer, Anthropic bills that customer's organization and returns no error.